Beautiful.ai MCP, the presentation connector for the Beautiful.ai plugin, starts from a description written by the user. According to its Claude marketplace listing, the user says what they need and receives a designed deck. The listing states that the deck is placed in the user's workspace and is built on the user's Brand Kit.